**Changing what Claude sees from a tool in the Agent SDK**

After a tool call succeeds, a Claude Agent SDK `PostToolUse` hook has two ways to shape the result through `hookSpecificOutput`. Adding information onto the end of the tool result is done with `additionalContext`. Swapping out the output entirely, before it reaches Claude, calls for a replacement field. The older one, `updatedMCPToolOutput`, is limited to MCP tools and so cannot rewrite a built-in tool's output. For built-in tools and MCP tools alike, in Python as well as TypeScript, the field to set is `updatedToolOutput`.